`tab_opened` marks a tab that opened during a call to the Claude API's browser use tool (`browser_toolset_20260801`), including one the page opened unasked. Return the acknowledgment text and a `browser_state` block listing every tab, with `"active": true` on the one your executor left active:

```json
[
  { "type": "text", "text": "Clicked element ref_5." },
  {
    "type": "browser_state",
    "tabs": [
      { "tab_id": "tab-1", "title": "Documentation", "url": "https://example.com/docs", "active": true },
      { "tab_id": "tab-2", "title": "Pricing", "url": "https://example.com/pricing" }
    ],
    "state_changes": [{ "type": "tab_opened", "tab_id": "tab-2" }]
  }
]
```

If the call failed, send no such entry; the tab appears in the `tabs` list of the next successful result.